**Keys that end a `/ship` or `/steward` watch**

Closing the `/tasks` list with `Esc` is harmless to a watch, the follow-up work that Claude does on a pull request in Claude Code after `/ship` or `/steward`. Other uses of the key do end it: `Esc` or `Ctrl+C` pressed at the prompt, or pressed while Claude is working, cancels the watch, and so does stopping its task from `/tasks`. The `Stopped watching` line then reports `the watch was cancelled`. Versions earlier than v2.1.331 print `its check-in was cancelled` instead.